Jonas, a backend developer, opened a Claude Desktop Code session on a shared Linux server over SSH. It started normally with no error card, but each time Claude tried to run the tests or another shell command, the command failed or was refused.

His organization sets `sshHostSandboxUnavailable` to `refuse`, which makes Claude Code on the host check the sandbox when it starts for a session and exit if the sandbox isn't available. Here the sandbox passed that check and broke afterward. In that case the session begins without the card "A required sandbox isn't available", and every shell command that would run inside the sandbox fails or is refused. The fault lies with the sandbox on the host, so Jonas contacts the server's administrator and asks them to repair it.